**Q: Once a Zoom recording is safely in my bucket, how do I get rid of the copy in Zoom's cloud?**

According to the Recording Download Pipeline guide in the partner-built Zoom plugin (anthropics/knowledge-work-plugins), you send a DELETE request to the meeting's recordings endpoint after the upload has succeeded. The URL is `https://api.zoom.us/v2/meetings/{encodedUuid}/recordings`, where `encodedUuid` is the URL-encoded meeting UUID, and the request carries a Bearer access token in the `Authorization` header. The guide puts this in a `deleteZoomRecording` function:

```javascript
async function deleteZoomRecording(meetingUuid) {
  const encodedUuid = encodeURIComponent(encodeURIComponent(meetingUuid));

  await axios.delete(
    `https://api.zoom.us/v2/meetings/${encodedUuid}/recordings`,
    {
      params: { action: 'trash' },
      headers: { 'Authorization': `Bearer ${accessToken}` }
    }
  );
}
```

Removing the Zoom copy is an optional step in the guide's workflow.